**Q: I want at most five advisor consults across a whole conversation. How do I enforce that, and must I scrub old advisor results afterward?**

Track the count in your own code. For a conversation-level budget on the Messages API advisor tool (type `advisor_20260301`, beta), which lets an executor model consult a stronger advisor model, count advisor calls client-side. After the fifth, remove the advisor tool from `tools` on later requests. Scrubbing is unnecessary: the `advisor_tool_result` blocks from earlier calls can stay in your message history. One side effect needs handling. If you send earlier thinking blocks back, removing the tool can return a 400 error, which you avoid by setting `prefix_mismatch_behavior` to `"drop_block"`.